**Q: I pay for Claude on my own individual plan. Can I add Claude Tag to our Slack with that?**

An individual plan doesn't qualify. Claude Tag, which is Claude working in a team's Slack channels with its own accounts in the team's tools, requires a Team plan or an Enterprise plan. Third-party deployments of Claude don't qualify either, so using Claude through one of those doesn't meet the requirement. To set up Claude Tag, you need a Claude organization on Team or Enterprise, and that organization holds the pairing with your Slack workspace.